**Q: riv2025-long-horizon-coding-agent-demo, commit `3744400`: which files, what changed?**

Commit `3744400` in this archived AWS re:Invent 2025 demo repository updated the prompts in three files:

- `prompts/system_prompt.txt`
- `prompts/canopy/system_prompt.txt`
- `claude_code.py`

Its purpose, according to the project's CLAUDE.md, was to enforce a CDK-first deployment flow. In that flow the agent commits its AWS CDK infrastructure with stub handlers, waits for CI/CD to deploy it, and only then writes the full backend. The same commit added `--region us-east-1` to all SSM commands, because the region flag had been missing from them before.